The Profit and Loss export is what the month-end-prep skill in Anthropic's Small Business plugin uses for a Zoho Books P&L, because the connector has no P&L endpoint. Claude is told to ask the owner for it before Step 2 of the close runs, even when the connector is connected. The owner gets it from Reports → Profit and Loss → Export for the target month. The skill supplies a one-line explanation: "Zoho Books doesn't expose reports through the connector, so I need the P&L export; everything else I can read directly."